**Q: I've shipped enough handbook revisions to know the version number gets forgotten. I'd guess the final checklist in Anthropic's handbook-updates skill includes it?**

Your guess is right. The `handbook-updates` skill in Anthropic's employment-legal plugin ends its output with a five-item checklist under "Ready to publish", and version number and date make up one item:

```markdown
- [ ] Cross-references updated
- [ ] State supplements updated
- [ ] [If benefit reduction: notice/consideration addressed]
- [ ] Version number and date updated
- [ ] Acknowledgment process (if required)
```

Two of the items are conditional. The notice or consideration item applies if the change reduces a benefit, and the acknowledgment process applies if one is required. The skill lists that process on the checklist but does not track acknowledgments itself.